**I'm fairly new to LlamaIndex and want Claude to be the model writing the answers. How do I plug it in, and which model string do I pass?**

Import LlamaIndex's `Anthropic` class and give it a model ID. Here is how the Claude Cookbook SubQuestionQueryEngine recipe (published March 1, 2024) does it in Python:

```python
from llama_index.llms.anthropic import Anthropic

llm = Anthropic(model="claude-opus-5-5")
```

The ID `claude-opus-5-5` selects Claude Opus 5.5. Before this step, the recipe installs the `llama-index-llms-anthropic` package and puts the Claude API key in the `ANTHROPIC_API_KEY` environment variable. It then assigns the object to `Settings.llm`, where `Settings` comes from `llama_index.core`.